**How `claudeMdExcludes` patterns match and combine in Claude Code**

`claudeMdExcludes`, the Claude Code setting that skips chosen CLAUDE.md instruction files, takes an array of patterns. Claude Code reads them as glob syntax and matches them against absolute file paths, as with `**/monorepo/CLAUDE.md`. The setting is accepted at any settings layer: user, project, local, or managed policy. When more than one layer defines it, the arrays merge across layers. The organization's managed CLAUDE.md remains exempt from every pattern.